**Unauthenticated servers under SEP-3415**

SEP-3415, the Model Context Protocol (MCP) Events extension proposal created 2026-10-05, defines three delivery modes: poll (request/response), push (a long-lived request that delivers notifications) and webhook (signed POSTs to a callback URL). An unauthenticated server is limited to two of them. It may offer poll and push, but webhook delivery is not available to it. For deciding which subscriptions to accept, such a server applies any server-side policy it chooses, and accepting every subscription is one permitted policy.